Claude Fable 5.2 emits JSON properties in the sequence that the schema declares them, required and optional alike, and so do Claude Mythos Preview and the other models numbered 5.5 or lower. A developer on these models should therefore pass over the property order stated for later models, along with the account of schema compilation meant for them. One item there still counts for every model: the 429 error. All of this sits in the Claude API guide "Structured outputs schema rules".